**How to test a new coding model the way Cognition does**

Cognition builds Devin, an autonomous AI software engineer. These steps are drawn from the practices and experiences that Silas Alberti, its SVP of Research, described in a claude.com article dated July 10, 2026.

1. **Hold public scores loosely.** Cognition has watched models ace a benchmark and then collapse in real use, so it trusts its engineers over any number. Alberti's phrase for this is "we trust no eval."

2. **Give the model a real workday.** Cognition's highest-taste developers use each new model for a real day of work. The bar is whether the resulting code is something they would keep.

3. **Grade for survival in a real codebase.** Cognition built its own benchmark, Frontier Code, because existing ones kept rewarding code that passed tests yet would not last in a real codebase. Alberti describes it as an "anti-slop" standard.

4. **Look past completion.** A finished job can still be faulty. A prior Opus model technically finished one database migration at Cognition while introducing a series of subtle bugs along the way. Claude Fable 5, given a migration that had tripped up earlier models, first stated the invariants it would hold itself to and then executed against them.

5. **Notice what engineers adopt.** Alberti traced the first real jump for Devin to Claude 3.6 Sonnet in late 2024, the first model that could reliably chain tools and hold a multi-step task. When his team plugged Claude 3.6 Sonnet into Devin, internal usage tripled.